"We aren't blocking anything yet, so why do people wait?" The question came from a developer at a greeting card company whose new Claude checker was running in shadow mode, while colleagues reported pauses on uploads and just before tools ran.

The checker is an AI security server for Inference hooks, available only to Claude Enterprise organizations. Two kinds of verdict are waited for in shadow mode as well as under enforcement:

- With **Validate tool calls** on, a response that produces a tool call frame waits for the verdict on that frame.
- With file checks on, each checked upload waits for its verdict.

A frame is the payload that Anthropic posts to the server for evaluation. Since shadow mode doesn't remove either wait, the remedy is a server that answers quickly on tool call and file frames, load-tested before a large rollout.